**Does the lookalike rule stop at Claude Code and Claude Cowork?** We steered clear of those two, but our interface on Claude Managed Agents borrows heavily from a different Anthropic app. Also, who would I even ask about this?

The rule reaches further than those two. A partner's product built on Claude Managed Agents (beta) should maintain its own branding and should not appear to be Claude Code, Claude Cowork or any other Anthropic product. An interface that could pass for a different Anthropic app is therefore covered, and it should be reworked around your own brand. Questions about branding compliance go to the Anthropic sales team, reachable at https://www.anthropic.com/contact-sales.